**Q: I'm writing a parser for browser tool calls in Claude's beta Messages API. Does every browser action come back in its own format, or can I handle them with one code path?**

One code path can read the envelope. In the beta Messages reference (`/v1/messages`), `BetaBrowserListTabsToolUseBlock`, `BetaBrowserMiddleClickToolUseBlock`, `BetaBrowserMouseMoveToolUseBlock`, `BetaBrowserNavigateToolUseBlock`, `BetaBrowserNewTabToolUseBlock` and `BetaBrowserReadConsoleToolUseBlock` share the same six fields:

- `type`, which is `"tool_use"` (also its default)
- `id`, a string matching `^[a-zA-Z0-9_-]+$`
- `input`, whose type depends on the tool
- `name`, the tool's name
- `toolset_name`, which is `"browser"`
- `caller`, which is optional

A `read_console` call with `caller` omitted looks like this:

```json
{
  "type": "tool_use",
  "id": "example_id-1",
  "input": { "tab_id": null },
  "name": "read_console",
  "toolset_name": "browser"
}
```

Branch on `name` to decide how to read `input`, since each tool has its own input type.